After Claude Code's built-in safety check ends, a required Auto mode check in Claude Desktop on 3P that comes back with no result leads the Claude tab and scheduled tasks to refuse the action, whereas Code either refuses or asks the user. Wherever Auto mode is permitted, browser actions in other modes may also send folder paths, a user name and similar session details to the provider. Shell commands in the Claude tab's Manual mode are checked by the provider too, apart from older Bedrock models and gateways with server-side checks off. That last check applies even when `autoModeEnabled` is `false`.